**Doesn't Claude summarize its reasoning automatically when thinking is on?**

*That's how it worked for me on Claude Opus 4.6. I turned on adaptive thinking for Claude Opus 5.6 and my "show reasoning" panel is blank.*

Your memory is correct for the older models. Claude Opus 4.6, Claude Opus 4.5 and Claude Opus 4.1 summarize their reasoning by default whenever thinking is on. Claude Opus 5.6 (`claude-opus-5-6`) returns empty `thinking` blocks by default, so you have to request reasoning summaries.

Set the `display` field of `thinking` in your Messages API request:

```json
"thinking": { "type": "adaptive", "display": "summarized" }
```

The summaries of reasoning arrive mixed with summaries of progress updates, the longer text between tool calls. The other value, `"updates"` (beta), keeps reasoning hidden, so it won't fill your panel with reasoning.